# Team policy: publishing daily Claude usage figures

This policy governs daily tables built from the Usage and Cost Analytics API (beta), which replaced our calls to the legacy Usage and Cost API.

**Rule 1. Stamp every table.** Record `data_refreshed_at`, the timestamp included in each response. Anything later than that time is missing or partial. The stamp is not proof that earlier usage is complete. A `null` stamp with empty `data` means no data was available for any part of the range.

**Rule 2. Never label a month final.** Data typically refreshes within 4 hours of the usage and can need up to 24. Values can still move later, and there is no fixed date after which a month is settled. Expectations formed on the legacy API don't transfer, because its usage data typically appears within about 30 minutes and its cost data is daily.

**Rule 3. Build daily tables one way.** Request `time_bucket_width=1d` with the `group_by[]` values the legacy report used, page with `limit=1000`, and add `order_by=time&order=asc` so days arrive in sequence. Then group the rows by `starting_at`.

**Rule 4. Use zeros with care.** Fill a missing day with zero, except a recent day, whose data might not have arrived. Leave those cells blank and mark them pending.

**Rule 5. Split long periods.** One request spans at most 31 days. Its `starting_at` must fall on or after January 1, 2026 and within the last 456 days. The legacy API accepted any range and paged forward bucket by bucket, so older jobs that sent a year in one call must now send several requests.